`description`, together with `name`, is what a coordinator agent reads when choosing whom to spawn from its roster (the agents it can delegate to) in a Claude Managed Agents multiagent session (beta). A useful description states what the agent is good at and what input to hand it. The Python SDK example below covers both points:

```python
extractor = client.beta.agents.create(
    name="Document extractor",
    description="Turns one document into one JSON file. Give it the input path and the output path.",
    model="claude-sonnet-5-6",
    system="Extract the requested fields and write the JSON file.",
)
```